The night before demoing a wine-cellar stocktaking agent, its builder wants someone to look over its settings against Anthropic's recommendations, and no colleague is around to do it. The agent runs on Claude Managed Agents (beta), Anthropic's hosted surface for stateful agents, so Claude Code can do the comparison. The `claude-api` skill bundled with Claude Code has a subcommand that checks an agent against the guide "Secure your Managed Agents deployment":

```text
/claude-api managed-agents-secure
```

He types the agent's ID after the subcommand. If he leaves it off, the skill asks him for it. Two preparations come first. The subcommand needs a current version of Claude Code, so he runs `claude update`. It also reads the agent through the `ant` CLI, which must be set up for the agent's workspace.